**Q: I've brainstormed with Claude Code and I think I'm ready to build. Is there anything worth doing before I tell it to start writing code?**

A: Anthropic's Thariq Shihipar adds one more step at that point. In his July 6, 2026 article "A field guide to Claude Fable 5: Finding your unknowns", he says that when he thinks he is ready to implement, he tends to ask Claude to put together an implementation plan for him to review. The plan concentrates on the parts most likely to change, such as data models, type interfaces or UX flows. Focusing it there lets Claude surface the things he might actually need to alter.